**Q: I'm new to administering Claude and keep seeing "unified Claude" and "unified HIPAA configuration." Are those the same thing, and do we need both?**

They sound alike but are different things. Unified Claude is a product experience that combines chat and Claude Cowork in one. The unified HIPAA configuration is an organization setting on Enterprise plans, applied by the Primary Owner, that lets your Business Associate Agreement (BAA) with Anthropic cover several products and features together.

You can have the configuration without turning on unified Claude. Unified Claude is one of the features that the configuration includes, and the BAA covers it only after the configuration is applied and an Owner has it turned on.